**My nf-core/sarek run keeps dying at the BQSR step, and I'm working with an unusual reference genome. What can I do?**

BQSR is the base quality recalibration step. When it fails, the sarek 3.7.1 reference in Anthropic's Bio-Research plugin advises checking first that known sites are available for your genome. For non-standard references, its advice is to skip the step with this parameter:

```bash
--skip_bqsr
```

The `--skip_bqsr` parameter defaults to false, so recalibration is skipped only when you ask for that. Since your genome is unusual, check the known sites, and add the flag if yours is a non-standard reference.